When a client's elicitation response reached one Model Context Protocol (MCP) server instance while the tool call that asked for the information was still running on another, the two had to be matched up. Operators mainly bridged that gap by giving all server instances a common storage layer. That was the situation before Multi Round-Trip Requests, according to SEP-2322 (created 2026-02-03), a proposal designed to avoid requiring such shared storage.